`Anthropic` is the NuGet package name of the Anthropic C# SDK, and `dotnet add package Anthropic` brings it into a project. Two `using` directives, `Anthropic` and `Anthropic.Models.Messages`, precede the request code. `new AnthropicClient()` makes the client, and the awaited `client.Messages.Create` sends a Messages API request on Claude Platform, with `Model.ClaudeOpus5_6` selecting Claude Opus 5.6.

```csharp
using Anthropic;
using Anthropic.Models.Messages;

var client = new AnthropicClient();
var message = await client.Messages.Create(new()
{
    Model = Model.ClaudeOpus5_6,
    MaxTokens = 1024,
    Messages = [new UserMessageParam { Content = "Hello, Claude" }]
});
Console.WriteLine(message);
```